"All done, all good," reports the admin dashboard of a sports league's website as soon as Claude finishes a group of match reports. Editors then find that some fixtures have no report at all. The developer had treated "the job finished" and "every item worked" as one signal.

The Message Batches API keeps them apart, and the Claude PHP SDK shows them in different fields. The batch has `processingStatus`, and the value to wait for is `'ended'`. Each result entry has `$entry->result->type`, which may be `'succeeded'`, `'errored'`, `'canceled'` or `'expired'`.

```php
$current = $client->messages->batches->retrieve($batch->id);

if ($current->processingStatus === 'ended') {
    foreach ($client->messages->batches->resultsStream($batch->id) as $entry) {
        echo $entry->customID, ': ', $entry->result->type, "\n";
    }
}
```

The dashboard can use the first field to decide when to read results and the second to mark each fixture's report as present or missing.